One detail about a client has changed, and Dmitri, who writes the integration code for a bookkeeping product built on Claude, has to correct the record that his company registered for that client. He worries that sending only the changed detail will blank out everything else.

That does not happen in the User Profiles API on the Claude platform. A user profile is the record of one end customer that a platform serves, and the Update User Profile endpoint changes its details:

```
POST /v1/user_profiles/{user_profile_id}
```

Any field that Dmitri does not send stays as it is. He can therefore send just the field he wants to change, with no need to resend the rest of the profile. The method is `POST`, the same as for creating a profile, but the path ends with the ID of the existing profile.